**Q: I don't have a particular fund in mind yet. I want to filter down to candidates by things like cost and performance. Does the Morningstar plugin for Claude have anything for that, and what can I filter on?**

The skill for this is `fund-screener`, one of five skills included in the Morningstar plugin for Claude. It is used when screening funds or ETFs (exchange-traded funds), which means narrowing them down by chosen criteria. Six kinds of criteria are listed for it: Morningstar category, ratings, fees, assets, returns and risk. Your interest in cost corresponds to fees, and your interest in performance corresponds to returns. The plugin as a whole draws on Morningstar's proprietary data and research through the Morningstar MCP server.